At a materials-testing lab, the IT developer has been asking colleagues to email copies of the sessions they run with Claude in their terminals, spreadsheets, and browsers, so that the sessions can be kept in one searchable store. Half of the copies never arrive.

The local session endpoints of the Compliance API replace those emails for a Claude Enterprise organization. A local session is one that runs on a user's machine, and the endpoints return its transcript. They cover sessions in Cowork, Claude Code, Claude Science, Claude for Microsoft 365, the Claude add-ins for Google Docs, Google Sheets, and Google Slides, and Claude in Chrome.

One condition limits the coverage: transcripts are captured while users are signed in with their Claude Enterprise account. The developer calls these endpoints, which live under `/v1/compliance/*`, with a Compliance Access Key carrying the relevant scope.